**`Couldn't revoke the MCP sign-in for` in Claude Code**

Claude Code shows `Couldn't revoke the MCP sign-in for` when it failed to revoke a sign-in tied to MCP (Model Context Protocol). The plural form is `Couldn't revoke <N> MCP sign-ins`, where `<N>` stands for the number of sign-ins. Both messages have the same fix: revoke each sign-in yourself at the service that the message names. This recovery step holds in the Claude Code CLI, the Desktop app and cloud sessions, because all three wrap the same CLI.